**Worked example: using an API key in Claude Code for one session**

Priya normally runs Claude Code on a Mac with her Claude subscription. For one afternoon she wants her usage charged to a project's API account, so she puts that account's key in the `ANTHROPIC_API_KEY` environment variable for the current terminal session only:

```
export ANTHROPIC_API_KEY='your-api-key-here'
```

To see the value, she runs `echo $ANTHROPIC_API_KEY` in the terminal, outside Claude Code. As long as the variable is set, the key is billed at API pay-as-you-go rates and her subscription's included usage is not used.

After she logs in successfully, Claude Code shows a notification, since both credentials are active and unexpected API charges are possible. Had this been her initial setup, Claude Code would have detected the key and asked her to confirm which authentication method to use. She types `/status` inside Claude Code, which reports the active method.

When the work is done, she clears the variable:

```
unset ANTHROPIC_API_KEY
```

This removal is temporary, which is enough here because she never wrote the key to a shell config file. She runs `/status` again in her next session and repeats it periodically, as recommended.

Linux uses the same commands as macOS. The Windows equivalents are these:

| Step | CMD | PowerShell |
|---|---|---|
| Set | `set ANTHROPIC_API_KEY=your-api-key-here` | `$env:ANTHROPIC_API_KEY="your-api-key-here"` |
| Check | `echo %ANTHROPIC_API_KEY%` | `echo $env:ANTHROPIC_API_KEY` |
| Remove | `set ANTHROPIC_API_KEY=` | `Remove-Item Env:ANTHROPIC_API_KEY` |